**Remote and WSL sessions are checked separately**

A robotics lab's administrator, Tomasz, supports students who work in three ways: directly on their laptops, over SSH on a lab server, and inside WSL. He assumed that one Claude Desktop check told him whether the organization's policy held in all three.

It doesn't. The on-device policy status check in Claude Desktop 5.1231.0 or later asks Claude Code, when started on the device for a session in the Claude or Code tab, whether it applies the policy values that Claude Desktop sent. Two kinds of session have their own check:

* A session over SSH is covered by policy status on the remote host.
* A Code session in WSL is covered by policy status in WSL, in Claude Desktop 18.19841.0 or later.

For a student's WSL problem, Tomasz looks for the `desktop_ssh_policy_check_failed` event with `backend_kind` set to `wsl`, not `desktop_local_policy_check_failed`.